**Reviewing a pull request command before Claude runs it**

You may want to approve each push or pull request yourself while a classifier keeps reviewing everything else. By default, Claude Code's auto mode lets both run unprompted, provided the push goes to the working repository and the pull request matches what you asked for. Blocked-list cases are excluded from that default, for example secrets or sensitive data leaving the repository, or a pull request aimed at another repository or organization. To insert the human step and still stay in auto mode, write `permissions.ask` rules for those commands, keeping in mind that matching is against the command as written.